"Be more specific" and "Clarify scope" are two of the solutions, alongside negative triggers (statements of when not to use a skill), that Anthropic's "The Complete Guide to Building Skills for Claude" gives for a skill that loads for unrelated queries. Both change the description field. The first narrows what the skill handles:

```yaml
# Too broad
description: Processes documents

# More specific
description: Processes PDF legal documents for contract review
```

The second marks a boundary:

```yaml
description: PayFlow payment processing for e-commerce. Use specifically for online payment workflows, not for general financial queries.
```